**Q: New to latency testing here. What does a fair A/B test of message threads on the Claude API look like?**

Run whole conversations through both versions, either on your eval or using the application's own timing. A message thread lets each call after the first send only its new messages, and each of those continuing calls needs the ID of the previous response. A probe that times isolated requests has no such ID to supply, so it can't measure a thread.

Turn prompt caching on in both the threaded and the unthreaded version. A thread caches nothing, and the model still reads the entire conversation, so the thread's effect is what it adds on top of caching. Leaving caching off on one side would mix the two effects together.